When Claude API traffic from a Rust application goes through a gateway behind a company's sign-in, the application may have to send its own access tokens. The beta Anthropic Rust SDK needs only an async function that fetches one. Caching is the client's job, and so is refreshing, which happens on two triggers: the token is about to expire, or a response comes back with status 401. That function is passed to the `credentials()` method of `ClientBuilder`.